For detailed examples of agent workflows, `patterns/agents` in the GitHub repository `anthropics/claude-cookbooks` points readers to Jupyter notebooks. Basic Workflows is the file `basic_workflows.ipynb`, the Evaluator-Optimizer Workflow is in `evaluator_optimizer.ipynb`, and the Orchestrator-Workers Workflow is in `orchestrator_workers.ipynb`. These are three of the notebooks that belong to the Building Effective Agents Cookbook.